**Where does `cache_control` go when most of my tools are deferred?**

*Our Claude API request builder stamps `cache_control` onto whichever tool it appends at the end. We're adopting the tool search tool, and the appended tools will now be deferred ones. Does the builder need to change?*

It does. A deferred tool is one marked `defer_loading: true`, which the tool search tool loads only when Claude discovers it. That flag and `cache_control` are mutually exclusive on a single tool definition, and the Claude API rejects the combination with a 400 error. Prompt caching and tool search can still be used in the same request. Change the builder so the cache breakpoint lands on a tool without `defer_loading: true`, for example one of the frequently used tools you keep loaded up front.